A brand's own website is usually the cheapest place to find its Facebook page, since a facebook.com link may appear in the footer or page source; `WebFetch` or the `firecrawl-scrape` skill can retrieve it. The fallback is a `WebSearch` for "<brand-name> facebook page", keeping only a `facebook.com/<slug>` result with a matching title and ignoring fan pages, personal profiles and other organizations' pages. Claude follows this order, set by the QuickDesign skill, to get an input for `quickdesign spy add`, the command that adds a brand to Spy Brands.